A game studio's tooling engineer has three requests in his queue. One team has shipped its title and is retiring its Slack channel. A second team wants Claude to stop replying in theirs. A third has tangled its configuration and wants a fresh start without losing what Claude has learned.

Each request maps to a different action in Claude Tag, whose API is in beta for Claude Enterprise organizations only. Channel removal suits the first team: it is meant for retiring a channel that used Claude, or for a channel whose sessions or memory are no longer needed. For the second team, the engineer changes the channel's settings to turn Claude off instead of removing anything. The third team needs a channel reset, which clears the channel's settings but keeps its sessions and its memory, the information Claude keeps about the channel between sessions.